A team running a homework-help chatbot wrote a script to pull the safety reports about their app's traffic. The script has never worked: whatever it asks for, the reply is a 400 error, whether it is listing reports or fetching a single one.

When every request to the Safety Cases API fails with 400, two setup items need checking. First, confirm that the Compliance API is turned on. Second, confirm that each request sends the `anthropic-version` header, which matters for a hand-written HTTP script where the developer sets the headers directly. Both checks apply, so passing one does not clear the other. The homework-help team should verify the Compliance API setting, then inspect the outgoing headers of a failing call and add `anthropic-version` if it is absent.